Suppose a Ruby server forks worker processes and also runs threads inside them, all talking to the Claude API. Which object from the Anthropic Ruby SDK holds up under each kind of concurrency? Sharing across threads is fine for `Anthropic::Client`, whose instances are threadsafe. Forking is safe for that client only at a moment when none of its HTTP requests is still in flight. For any other class in the SDK, assume no lock guards its internal data unless that class is specified otherwise.